`--beta efs-2026-10-01` belongs on `ant` CLI commands that send a workspace request setting `inference_data_privacy`. Examples are the attach and detach requests for customer-owned storage on Google Cloud Storage, a feature of Enterprise Frontier Safeguards (EFS), which is in beta on Claude Platform. The CLI doesn't send `anthropic-beta: efs-2026-10-01` on those Admin API requests by itself. It does send the header on External Storage requests, the ones about Anthropic's record of your bucket.

```bash
--beta efs-2026-10-01
```